When an application already holds a vault's ID and wants to look up that one vault, it makes a GET request to the vaults path followed by the ID. Vaults are where Claude Managed Agents keeps the credentials that agents use while a session runs. The beta Claude API endpoint for this single-vault lookup is named Retrieve a Vault, and its route is `GET /v1/vaults/{vault_id}`.